**We make most of our money in summer. How is the tax-season-organizer skill supposed to handle a lopsided year like ours?**

The skill, part of Anthropic's Small Business plugin, normally projects full-year profit by straight-line annualizing: year-to-date (YTD) net profit divided by months elapsed, times 12. That method assumes the rest of the year looks like the part already earned, which the skill says is simply wrong for a seasonal business. Claude is told to ask once whether the year runs evenly. If it does not, Claude should use your own sense of the full year and label that figure "owner estimate, not projected from YTD."